A reporting job that pulls both usage and cost figures from Claude Platform on AWS calls two analytics routes, and both are CloudTrail Data events. For cost, the job sends `GET /v1/organizations/analytics/cost`, which AWS IAM permits through `ListAccountCost`. For usage, it sends `GET /v1/organizations/analytics/usage`, permitted through a different action, `ListAccountUsage`. The job's principal needs both actions to make both calls.